**Full content** is a setting on a Claude API OpenTelemetry destination, the OTLP endpoint that receives the API's spans. Choosing it doesn't guarantee that prompts and responses appear in the exported spans. If they are absent despite this setting, your organization might have a HIPAA or FERPA data-handling restriction with Anthropic, so that is the thing to check.